A marketing analyst has a pile of exported spreadsheets and weekly performance numbers. She assumes an assistant designed for programmers is useless to her, until a developer on her team offers to build her one.

The developer's reasoning comes from Anthropic's September 29, 2025 article on the Claude Agent SDK. Its key design principle is to give agents a computer, allowing them to work like humans do. Anthropic explains that terminal access made Claude in Claude Code effective at non-coding tasks as well. With tools to run bash commands, edit files, create files and search files, Claude can read CSV files, search the web, build visualizations, interpret metrics and do other digital work. Anthropic sums this up as creating general-purpose agents with a computer. The analyst's CSV exports and metrics match the kinds of work on that list.